# OAuth scopes for Zoom Whiteboard projects

The Zoom Whiteboard API has endpoints for projects, which whiteboards can be moved into and which can be shared with collaborators. The granular OAuth scopes reference (granular-scopes.md) in the oauth skill of the partner-built Zoom plugin, kept in Anthropic's knowledge-work-plugins repository, lists the scope strings that go with each project endpoint. They fall into three families, named after the resource that they touch.

The first family concerns the project itself. Creating one is `whiteboard:write:project`, getting one is `whiteboard:read:project`, updating its basic information is `whiteboard:update:project`, and deleting it is `whiteboard:delete:project`. Listing all projects departs from the naming pattern and uses `whiteboard:read:list_projects`.

A second family, `project_whiteboard`, governs which whiteboards a project contains. Moving whiteboards to a project is `whiteboard:write:project_whiteboard`, and removing them from it is `whiteboard:delete:project_whiteboard`.

The third family, `project_collaborator`, has four members. Sharing a project to new users is `whiteboard:write:project_collaborator`, getting its collaborators is `whiteboard:read:project_collaborator`, updating them is `whiteboard:update:project_collaborator`, and removing a collaborator is `whiteboard:delete:project_collaborator`.

Every scope in these three families also appears in the reference with `:admin` added at the end, as in `whiteboard:write:project:admin` or `whiteboard:read:list_projects:admin`.

Sharing a project should not be confused with changing a whiteboard's share setting. The reference places that endpoint in a separate Settings group, where updating the share setting uses `whiteboard:update:share_setting` or `whiteboard:update:share_setting:admin`.